Tokens with no Project ID in a per-Project usage report were not necessarily all used outside claude.ai Projects. Besides usage outside a Project, the null value covers products that don't record a Project at all, most of the usage that predates the capture of Project IDs, and some usage with no Project assigned at the time it ran. This is how the `claude_project_id` field behaves on `GET /v1/organizations/analytics/usage`, the Claude API's beta Get Token Usage By Dimension endpoint, where that dimension is for Claude Enterprise organizations only.